**Q: I run a shop on Cafe24. Is there anything in the Claude marketplace aimed at stores like mine, and who makes it?**

Yes. The Claude marketplace lists a plugin titled "카페24 매출·전환율 개선 스킬 - Automations.app", which translates as Cafe24 sales and conversion rate improvement skills. Automations.app makes it, and the marketplace marks it "Anthropic verified". According to its listing, the plugin is a set of 10 skills for improving the sales and conversion rate of online shopping malls built on Cafe24 (카페24). Note the language before you choose it: the listing describes all 10 as Korean-language skills, and the listing itself is written in Korean.